Prefill is the technique of writing the opening of Claude's reply in the request so that the model continues from that text. On Claude Sonnet 5.6, whose Claude API model ID is `claude-sonnet-5-6`, prefill is a request setting that can return a 400 error. It appears alongside forced tool use and sampling parameters among the settings covered by "Request requirements" in the Claude Sonnet 5.6 migration guide.